Following along with an older tutorial video, Tomás opens the browser page for testing his Python Model Context Protocol (MCP) server. The presenter clicks a button to get the server running, but Tomás scans his screen twice and finds no such button.

He is looking at a newer release of the MCP Inspector, the browser-based testing tool in the Python MCP SDK. Version 1 showed a "Connect" button beside a "Disconnected" status, and clicking it started the server. The `mcp dev mcp_server.py` command now launches version 2, which needs Node.js 22.19 or later and handles this step differently: the server appears as a card, and the card has a switch. Tomás turns on the switch on his server's card, which does the job that "Connect" did in version 1.